**Q: I'm a new paralegal. When the ip-legal fto-triage skill handles a patent, what does it record?**

For each relevant patent found or supplied, the freedom-to-operate triage skill in Anthropic's claude-for-legal repository has Claude capture:

- patent number (with application number if different) and jurisdiction;
- title, assignee and inventors;
- priority date, issue date and expiration date;
- maintenance fee or in-force status;
- counts of independent and dependent claims;
- the independent claims as issued, plus relevant amended claims from post-grant proceedings;
- related proceedings: IPRs (inter partes reviews), PGRs (post-grant reviews), reexaminations, litigation history and outcomes at the PTAB (Patent Trial and Appeal Board);
- highlights from the file wrapper, the prosecution record: prosecution disclaimers, amendments that narrowed the claims and statements about scope.